`read_console` and `read_network` work incrementally for each tab. These optional members of the Claude API's browser use tool (`browser_toolset_20260801`) return console entries and network requests respectively, and a call covers only what accumulated since the previous read of that tab. There is also an earliest point: entries exist only from the moment your browser automation attached to the tab. An empty result is therefore no evidence that an already-open tab had no traffic.